The Model Context Protocol (MCP) Tool Annotations Interest Group asks in its charter whether additional static tool annotations are worth standardizing. A second part of that open question is which ones would serve both server authors and client authors. The current set of tool annotations consists of `readOnlyHint`, `destructiveHint`, `idempotentHint` and `openWorldHint`, and the group also assesses whether these adequately serve the two audiences. The charter leaves the matter of additions unresolved.